How can Claude Platform resources join the review, plan, and apply routine that already governs the rest of a company's infrastructure? They need to be described in Terraform code, and the Anthropic Terraform provider is what manages them from there. One caution comes with that choice: the provider is a beta product, so a resource type or an argument may look different later. A committed lock file lets you pick the moment to take on those differences.